**How tool output is packaged for Claude**

Once an application has executed a function that Claude asked for through the Claude API, it has three things to report: which request is being answered, what the function returned, and whether an error occurred. These go into the properties `tool_use_id`, `content` and `is_error` respectively. The structure holding them is the tool result block, identified by the type `"tool_result"`. A Python example for a current-time tool:

```python
{
    "type": "tool_result",
    "tool_use_id": response.content[1].id,
    "content": "12:47:13",
    "is_error": False
}
```